Finance, law, multilingual text and healthcare are the areas named in four Voyage AI embedding models that were still to come when the Claude Cookbooks embeddings guide was written. Each one carried the label "coming soon" rather than a context length or embedding dimension. The guide gave their names as `voyage-finance-2`, `voyage-law-2`, `voyage-multilingual-2` and `voyage-healthcare-2`.